Someone who wants an earlier version of a file in Folder can look at the file's history and put a version back, and one skill in the Folder plugin from the Claude Marketplace covers both steps. That same skill brings files in from a link or from the computer, and it finds, reads, saves and edits files. Questions about a person's files and requests to save one are its intended triggers. Its name is `folder-files`.